**The empty-list result of a Claude Tag lookup**

An empty list is one of the results that List Slack Workspaces or List Slack Channels can give when filtered by all of their Slack ID parameters (`slack_workspace_id`, plus `slack_channel_id` for channels). It says that nothing is set up under those IDs, where set up means that Claude Tag holds a settings record. One case needs a second look: a channel shared with a whole Slack Enterprise Grid might be stored under the Grid's ID. Both requests belong to the Claude Tag API, a beta for Claude Enterprise organizations only.